A cloud architect at a tax authority has spent years working in the department's Amazon cloud setup, and her colleagues rely on it. When a director suggests using AI agents, her first question is whether they could run in that familiar environment.

Anthropic put this topic on the agenda of its webinar "Best Practices for Government: Expanding Claude Across Your Department", scheduled for January 20, 2027, from 3:00 to 4:00 PM GMT. The item read: "Learn how Claude Managed Agents can run in the AWS environment you already trust". It concerned Claude Managed Agents specifically, and AWS was the environment it named. The webinar was aimed at government departments that already access Claude through a cloud provider, and its wider subject was the rollout of Claude Code and Claude Desktop on Amazon Bedrock, Google Cloud's Agent Platform or Microsoft Foundry.